**Recognizing an external key entry in Claude API output**

A JSON object with `"type": "external_key"` and an `id` such as `ekey_01SDCCSbTxrXDpWc1phhtcfK` is an external key config. In the sample 200 response, such an entry shows `"prod-us-key"` as its `display_name`, `"us"` as its `geo`, `{"type": "attached"}` as its `attachment` and `uprof_01SDCCSbTxrXDpWc1phhtcfK` as its `user_profile_id`. It also includes a `provider_config` object and two timestamps, `created_at` and `updated_at`. Entries like this fill the `data` array returned by `GET /v1/organizations/external_keys`, the Claude API's List External Keys endpoint.